A compaction request under the `compact-2026-09-04` beta (on-demand compaction on the Claude API) is rejected if it includes any of three settings:

- `output_config.format`
- `stop_sequences`
- `tool_choice` whose type is `any` or `tool`

Remove them from the call that sets `"compaction": {"type": "summarize"}`. The conversation's `system`, `tools` and `thinking` settings are different: the compaction request runs under those and keeps them.